Anthropic's usual advice that a platform keep the key and safety data bucket gives way in one arrangement, where every customer has a bucket and key of their own. The platform's eligibility duties drop away too: it neither checks customers nor marks them as eligible. A company serving Claude lands in this arrangement when Anthropic has told it that its customers apply directly. It is the direct application case of Enterprise Frontier Safeguards (EFS) for customer traffic, which is in beta.